**Q: Replying to a bottom-of-page comment in Confluence. I send both `pageId` and `parentCommentId`, right?**

No, send one. These page-level comments are called footer comments, and the endpoint reference in the confluence-api skill of Anthropic's claude-tag-plugins repository says `POST /api/v2/footer-comments` takes a `body` plus exactly one parent field. The choices are `pageId`, `blogPostId`, `parentCommentId`, `attachmentId` and `customContentId`, so a reply to a comment carries `parentCommentId` alone.

To edit a footer comment afterwards, call `PUT /api/v2/footer-comments/{id}` with the version number you read plus 1:

```
{"version":{"number":<version you read + 1>},"body":{...}}
```

The replies in a thread are read from `GET /api/v2/footer-comments/{id}/children`.